Trading lost reasoning for a successful response is an option when a Claude Opus 5.6 conversation has an edit that fails the prefix check on resent thinking blocks. The cost can include more output tokens, so this is a temporary measure. Each request left in the conversation needs the header `anthropic-beta: thinking-binding-controls-2026-08-01` and a `block_binding` entry within `thinking`, shown here alongside a `display` value:

```json
{
  "thinking": {
    "type": "adaptive",
    "display": "summarized",
    "block_binding": { "prefix_mismatch_behavior": "drop_block" }
  }
}
```

The value that discards the failing blocks is `"drop_block"`.